"AI Fluency for small businesses" on Claude Academy takes the 4D Framework (Delegation, Description, Discernment, and Diligence) and applies it to everyday business tasks. Research, customer data, and operations are examples of the work it covers. The resource approaches these tasks in a way that stays true to the mission and values of the business using AI.